Security engineer Wen starts drafting a long firewall allowlist of every external site that Claude Code sessions might call through the company's self-hosted Agent Proxy. The list changes weekly and keeps breaking builds.

The recommended network plan puts the tight rule on the inbound side. Only Wen's runners should be able to reach the proxy's listener, or the TLS terminator in front of it if there is one. Every other client should be blocked.

Outbound access stays open at the firewall. Claude Tag bundles, whose domain entries allow or block hosts, decide what sessions can reach beyond the Anthropic hosts allowed by default. Because the proxy connects to private address ranges, Wen still blocks new connections to internal ranges that sessions don't need, such as admin and production networks.